Scan results under Skill content scanning, the Claude Enterprise feature for custom Skills in claude.ai and Claude Cowork, determine whether a Skill is usable:

- Failed scan: blocked from use.
- Scan not yet completed: blocked from use.
- Passed with a warning: usable behind a caution notice.

Some Skills that failed can still be allowed. Organization owners can do this, as can members whose custom role can manage **Libraries**.